Which extended thinking mode should new PHP code use with a Claude 4.6 or later model? The recommended one leaves both the timing and the amount of reasoning to Claude, so the request names no token budget. That mode is called adaptive thinking. With the Anthropic PHP SDK it is requested through `$client->messages->create()`, as in this multiplication prompt for Claude Opus 5.6, which also asks for the thinking text in summarized form.

```php
use Anthropic\Client;

$client = new Client();
$message = $client->messages->create(
    model: 'claude-opus-5-6',
    maxTokens: 16000,
    thinking: ['type' => 'adaptive', 'display' => 'summarized'],
    messages: [['role' => 'user', 'content' => 'Solve: 27 * 453']],
);
```